**Q: Untagged replies seem like an FAQ-bot thing. Any value for an engineering team's project or incident channels?**

They go beyond FAQs. In a project channel, Claude Tag can reply without an @-mention when someone asks "what did we decide about the API?" by finding the decision and answering. If the follow-up is "how does that affect the mobile work?", Claude connects the decision to that other work, which speeds up the conversation. An incident channel uses a different strength. There Claude reads the reports as they arrive, notices a pattern across them, and flags it, so the team benefits from that pattern recognition without anyone having to tag Claude.